On startup, a gardening-advice app logs "online lookup OK" for its Claude model and assumes that every frost-date query will succeed from then on. The developer wants to know how far that green light can be trusted.

The check reads the Models API's `server_tools` capability, which has one flag for each of two tools: `server_tools.web_search.supported` and `server_tools.code_execution.supported`. Each flag is `true` when the model accepts at least one version of that tool. It does not promise every version, so the particular web search version the app sends is not confirmed by the flag alone.

Organization settings are a second limit. A request using a supported tool can still fail because of them; an administrator can disable web search, for example. The app should keep a fallback reply for lookups that fail despite a `true` flag.